Finding an organization's heaviest Claude consumers means choosing a measure: tokens, number of requests, or cost. Charting consumption over time means choosing a granularity: per minute, per hour or per day. A finance report might take daily buckets, and a question like "which API keys spend the most this month?" takes a ranking by cost. Both kinds of output come from the Usage and Cost Analytics API, a beta API on Claude Platform.